Registering a webhook for `session.status_run_started` gives a Claude Managed Agents self-hosted sandbox (an environment with `config.type: "self_hosted"`, where tools execute on your infrastructure) an alternative to the always-on `EnvironmentWorker.run()` loop. Each delivery of the event is verified first. The worker then drains the environment's work queue with the SDK's work poller, which stops once nothing is left, and passes every item it claims to `handle_item()`. The drain belongs in a background task, outside the HTTP handler, because a session run outlasts the webhook delivery timeout.